**`/skill-name` at the start of a message**

`/deploy staging`, typed as the opening of a message in Claude Code, runs the `deploy` skill directly. The rule is general: a skill's slash name placed at the start of the message makes Claude Code run that skill. Position matters, because the same name written after plain text only gives Claude permission to run the skill and doesn't run it.

```text
/deploy staging
```